A moderation prompt for Claude can follow a fixed order: a role, the rules, and then the content under review. The opening line "You are a content moderation expert tasked with categorizing user-generated text based on the following guidelines:" sets the role. Two headed lists, BLOCK CATEGORY and ALLOW CATEGORY, hold the rules. The content goes between tags, with a placeholder standing in for the user's words:

```text
<user_text>{{USER_TEXT}}</user_text>
```

That layout is the example prompt structure in the Claude Cookbook recipe "Building a moderation filter with Claude", dated March 3, 2024.